**How to create a Claude CMEK key and grant access with the Azure CLI**

These steps create a customer-managed encryption key (CMEK) in Azure Key Vault for Claude Platform or Claude Enterprise.

1. Get the Anthropic organization ID. Copy it from the Organization settings page in the Claude Console, or from **Organization and access** under **Organization settings** in claude.ai. Use the UUID alone, in lowercase, with no `org_` prefix.

2. Create the service principal for Anthropic's application, `anthropic-cmek-client-us`, and copy `id` from the output.

```bash
az ad sp create --id 8635ae1a-3e5d-44e8-a4ed-e0f614466f87
```

If the command exits with an "already exists" error, read the `id` this way:

```bash
az ad sp show --id 8635ae1a-3e5d-44e8-a4ed-e0f614466f87 --query id -o tsv
```

3. Create the key. The command makes a 256-bit AES key, which needs a Premium vault, restricts it to wrapping and unwrapping, and tags it with your organization ID.

```bash
az keyvault key create \
  --vault-name <your-vault-name> \
  --name <your-key-name> \
  --kty oct-HSM --size 256 \
  --ops wrapKey unwrapKey \
  --tags anthropic-org-<ORGANIZATION_UUID>=true
```

For RSA, swap `--kty oct-HSM --size 256` for `--kty RSA-HSM --size 3072` (Premium vault) or `--kty RSA --size 3072` (any vault).

4. Assign the role, using the `id` from step 2 as `<sp-object-id>`. The scope ends in the key's path, so the grant applies to the key rather than the vault.

```bash
VAULT_ID=$(az keyvault show --name <your-vault-name> --query id -o tsv)

az role assignment create \
  --role "Key Vault Crypto Service Encryption User" \
  --assignee-object-id <sp-object-id> \
  --assignee-principal-type ServicePrincipal \
  --scope "${VAULT_ID}/keys/<your-key-name>"
```

In the Azure portal, the equivalent is **Add > Add role assignment** on the key's own **Access control (IAM)** tab. Either route lets Anthropic read the key's metadata and wrap and unwrap other keys with it.